# `options.cwd` and the options object of `resolveSettings()`

`options.cwd` is the directory that `resolveSettings()` resolves project and local settings relative to. It is a string whose default is `process.cwd()`. `resolveSettings()`, an alpha function of the TypeScript Agent SDK that computes effective Claude Code settings, takes a single options object, and every field in that object is optional, `cwd` included.

```typescript
import { resolveSettings } from "@anthropic-ai/claude-agent-sdk";

const resolved = await resolveSettings({ cwd: "/path/to/project" });
```